**A colleague told me Access Transparency needs both a customer-managed key and Anthropic Human Review switched off. Is it really both?**

Either one can turn it on, so the two aren't jointly required. On Claude Platform, Enterprise Data Controls gives you two options for Anthropic-managed storage. The first is a customer-managed key, which encrypts your data with a key kept in your own key management service. The second is turning off Anthropic Human Review. Access Transparency can be turned on by the first option or by the second.

To have these options, your organization accepts the EFS and Enterprise Data Controls terms. That acceptance provides Enterprise Data Controls together with Enterprise Frontier Safeguards (EFS), the beta Zero Data Retention offering for eligible organizations that use Claude's most capable models.